To let one cell flip a whole discounted cash flow (DCF) model between Bear, Base and Bull assumptions, a spreadsheet can gather the active scenario's values into a consolidation column. Each cell there uses INDEX to pick from the scenario blocks according to a case selector such as `$B$6` (1=Bear, 2=Base, 3=Bull):

```
=INDEX([Bear FY1 growth]:[Bull FY1 growth], 1, $B$6)
```

This column usually sits immediately to the right of the blocks. Claude is told to build scenarios this way by the dcf-model skill, found in the model-builder plugin of Anthropic's anthropics/financial-services repository on GitHub.